**Troubleshooting: setting up the single-cell-rna-qc skill in Claude.ai and Claude Code**

The single-cell-rna-qc skill lets Claude do quality control on single-cell RNA-seq data. These entries cover questions that come up while adding it.

**"I can't find skills, or there is no Add option, in Claude.ai."**
The normal sequence for an individual user is to download the skill's ZIP file, open skills in Claude, select Add, choose the upload option, and select the zip file. When skills or Add is missing, go to Settings, search for "Code execution", and make sure that it is on. If your account is on a Team or Enterprise plan, contact your team admin.

**"I'm an Organization Owner. What should I check before I upload the skill?"**
On a Team or Enterprise plan, open Organization settings in Claude.ai, search for "Skills", and click the first result. Two switches matter there, one for skills and one for code execution. Both need to be turned on, so check each of them rather than stopping at the first.

**"I unzipped the skill for Claude Code. How do I know that it is installed?"**
Start Claude Code and run:

```
/skills
```

The name `single-cell-rna-qc` should appear in the list. If it doesn't, compare your files with the expected location, which is `~/.claude/skills/single-cell-rna-qc/SKILL.md`.